**Wrapping a plain string as custom tool output**

A Go string such as "All 42 tests passed." needs two layers of wrapping before it can serve as a custom tool's result in Claude Managed Agents. The inner layer is a text block, `anthropic.BetaManagedAgentsTextBlockParam`. The outer layer is a union value whose `OfText` field points to that block. A slice of those values, typed `anthropic.BetaManagedAgentsUserCustomToolResultEventParamsContentUnion`, becomes the result's `Content` in the beta Go SDK. Calls with `evaluated_permission` of `deny` are neither run nor answered, and `ask` calls are confirmed before the tool runs.

```go
block := &anthropic.BetaManagedAgentsTextBlockParam{Text: "All 42 tests passed."}
content := []anthropic.BetaManagedAgentsUserCustomToolResultEventParamsContentUnion{
    {OfText: block},
}
```